**Q: I'm new to the Microsoft side of this. When a developer does the Entra ID sign-in inside Claude Code, what gets sent to Microsoft and what comes back?**

With in-app Entra ID sign-in under an Enterprise Admin Console connection, Claude Code 2.1.345 and later contacts Microsoft at `login.microsoftonline.com`. It sends two values from your console settings, the **Entra ID tenant ID** and the **Entra ID client ID**. It also sends values from the sign-in itself: the authorization code or device code, and the refresh token.

Microsoft returns an access token for Azure AI services. That token signs model requests, so Claude Code goes on to send it to your cloud provider, or to the provider's base URL if you set one.